A maintainer sits down to refresh a set of Claude skills after some months away and wants to know which statements may have gone stale as packages and specs moved on. Reading every file to hunt for version numbers would take the afternoon.

In the mcp-server-dev plugin, part of Anthropic's claude-plugins-official GitHub repository, that hunt is already done. The `build-mcp-server` skill carries a reference file, `references/versions.md`, that gathers every version-sensitive claim in one table and says to check these first when updating the skill. Each row gives the claim, where it is stated and when it was last verified. The six pins cover the ext-apps package, the Claude Code version for elicitation, the MCP spec date for auth, the MCPB manifest schema, Cloudflare's `agents` SDK and a Cloudflare template path. All six were last verified in 2026-03.